# Compatibility Reference Card: Models, Tool, and Platforms for Agent Skills

Agent Skills (folders of instructions, scripts, and resources that extend Claude) work in a Messages API request when the model, the tool list, and the platform all line up.

## Model

| Family | Model IDs supported for Agent Skills through the API |
| --- | --- |
| Fable | claude-fable-5-2, claude-fable-5-1, claude-fable-5 |
| Mythos | claude-mythos-5-2, claude-mythos-5-1, claude-mythos-5, claude-mythos-preview |
| Opus | claude-opus-5-6, claude-opus-5-5, claude-opus-5, claude-opus-4-8, claude-opus-4-7, claude-opus-4-6, claude-opus-4-5-20251101 |
| Sonnet | claude-sonnet-5-6, claude-sonnet-5-5, claude-sonnet-5, claude-sonnet-4-6 |
| Haiku | claude-haiku-5-5, claude-haiku-4-5-20251001 |

## Tool

A Skill executes in the code execution environment, which makes the code execution tool a prerequisite. Declare it in the request's `tools` array, as in this Python argument:

```python
tools=[{"type": "code_execution_20250825", "name": "code_execution"}],
```

The same dependency constrains model choice: pick a model that the code execution tool names in its own API support section.

## Platform

Authenticate with credentials for the Claude API itself or for a cloud platform that offers Skills.

| Platform | Status | Conditions |
| --- | --- | --- |
| Claude API | Stable | |
| Claude Platform on AWS | Stable | |
| Claude Models on Google Cloud (Anthropic managed) | Stable | |
| Microsoft Foundry | Stable | Hosted on Anthropic deployments only; skill version download is unsupported |

The Foundry row carries two limits. A Foundry deployment of any kind other than Hosted on Anthropic cannot use Skills. And even on a qualifying deployment, the call that downloads a skill version, `GET /v1/skills/{skill_id}/versions/{version}/content`, is not supported, so tooling that depends on it cannot run against Foundry.